Discord is the first stop for a new Model Context Protocol (MCP) contributor. Contributors talk about the protocol there, and MCP's working groups and interest groups are represented in the space. After joining, the newcomer chooses the working group or channel that covers their area, using `#general` when nothing fits, and posts in the group's channel what they want to work on. Every group's page names its leads. To find a task, read the open issues of the specification repository or ask in the channel what needs doing.